**Q: I've negotiated vendor paper for years, and my sense is that tight, targeted markups get accepted faster than replacement text. Does the claude-for-legal vendor review skill take the same view?**

It does. The vendor-agreement-review skill in Anthropic's claude-for-legal repository calls these "surgical redlines": striking a word, inserting a phrase, or restructuring a subclause. According to the skill, such edits signal "we have specific asks" and are faster to read, understand and accept. Its tie-breaker is "When in doubt, smaller." The skill also points to how the client perceives the work. Someone who receives a surgical redline trusts that the reviewer read carefully, whereas someone handed a wholesale replacement wonders whether the reviewer read the contract at all.